Yuki has a large pull request to review before the end of the day. She has been asking Claude Code about it one angle at a time, first correctness, then performance, then test coverage, and waiting for each pass to finish before she starts the next.

Subagents in Claude Code are good for this kind of parallel work. They handle separate pieces at the same time, and the main session, the one Yuki is talking to, aggregates the results. For her diff, each review dimension can go to its own subagent.

Reviewing a diff along separate dimensions is one of several jobs that suit subagents. They can also search different parts of a codebase at once, or generate competing implementations simultaneously, with the main session gathering what comes back.